**Q: Can you walk me through what happens in the browser when someone connects my app to Zoom? I'm fuzzy on where the code comes from.**

In Zoom User Authorization OAuth, as laid out by the Zoom plugin's OAuth guide (a partner-built Claude plugin in anthropics/knowledge-work-plugins), the user first clicks "Add App". Your app redirects the browser to `https://zoom.us/oauth/authorize` with these parameters:

```
client_id={ID}
redirect_uri={URI}
response_type=code
state={RANDOM}
```

The `state` value is random. Zoom shows the user an "Allow" page, and once the user clicks "Allow", Zoom redirects the browser to your callback:

```
{REDIRECT_URI}?code={CODE}&state={STATE}
```

That `code` parameter is the authorization code, which the browser delivers to your app.